Before launching an agent that grades programming homework, a developer at an online school maps what a sandbox can touch. Some services listen on ports of the Kubernetes nodes themselves, and he has marked those as covered by the network rules that came with his install. The school self-hosts Claude Managed Agents (beta) with Anthropic's `cma-sandboxes` Helm chart, which runs each session in its own pod behind the chart's network policies.

That mark is wrong. The network policies don't extend to the ports on which the cluster's own nodes listen. This holds on every cluster that the chart runs on, whether GKE, Amazon EKS, or another, so switching `egress.mode` to `fqdnGke` on GKE with Dataplane V2 doesn't close the gap.

Isolating the nodes is the school's job. The chart's install guide, in the `anthropics/anthropic-cli` GitHub repository, covers it under "Node isolation you own".